To show how a drug produces clinical benefit, a generated protocol traces a chain. A receptor, enzyme, pathway or cell type is named as the target, and the drug's interaction with it is described, for example as agonist, antagonist or inhibitor. Cellular effects, tissue-level effects and clinical effects follow in turn. The chain is connected to disease pathophysiology and backed by cited preclinical and clinical data. Anthropic's clinical-trial-protocol skill, in the anthropics/healthcare GitHub repository, calls this part of Section 6.1 the Mechanism of Action.